Light's connector for Claude, offered in the Claude marketplace, covers company cards held in the Light finance platform. Once it is connected, a user can ask Claude to look up cards and card transactions and to edit draft transactions. Its tool list has four card-related names: `get_card_details`, `get_card_transaction_details`, `modify_draft_card_transactions` and `attach_card_transaction_receipt`.